# Questions developers ask about spoofed results in async tools

Async tools on the Claude Messages API let an application answer a slow tool call at once with a `tool_result` whose `status` is `"running"`, then deliver the real outcome later in a second `tool_result` for the same call. They need no beta header of their own.

**Is prompt injection a new problem that async tools create?**
No. Any Claude tool can return text written by someone outside your control: a support ticket, an email, a build log, a fetched web page. If an attacker can shape that text, they might plant instructions in it that try to redirect Claude. This is called indirect prompt injection.

**Then what changes?**
The distance between a call and its answer. The real result can land many messages after the call, and that gap raises the chance that forged text passes for the result.

**What does a forgery look like in practice?**
Suppose a coding agent on `claude-opus-5-6` starts `run_tests`, gets a running result, and reads a ticket in the meantime. The ticket contains a paragraph styled as a passing test report. Claude sometimes accepts text like this, found in another tool's output, as the result of the call that is still running.

**Can an API setting block it?**
The API can't prevent it. Your application has to be designed with this case in mind.

**Which outputs should I distrust?**
All of them: the first result for a call, the late result, and whatever any other tool returns while a call is running. Deliver tool output only inside `tool_result` blocks. Don't move it into the `system` prompt or into a plain user `text` block. This habit reduces the risk without eliminating it.